Priya runs a continuing-education program and wants her script to set up a home for each course's recorded videos, edit it later, and remove it when the term ends. In Zoom Events, such a home is a Video On-Demand (VOD) channel.

The granular scopes reference in the Zoom plugin for Claude, part of Anthropic's knowledge-work-plugins repository, gives the OAuth scope (the permission string) for each channel endpoint. Create VOD channel uses `zoom_events:write:vod_channel`. Get VOD channel details uses `zoom_events:read:vod_channel`, and Delete VOD Channel uses `zoom_events:delete:vod_channel`. List channels has its own scope, `zoom_events:read:list_all_vod_channels`. Two endpoints, Update VOD channel and VOD channel actions, share `zoom_events:update:vod_channel`, so Priya's six endpoints come to five distinct base scopes. The reference lists every one of them with an `:admin` variant as well, such as `zoom_events:update:vod_channel:admin`.